**Hooks run shell commands, so I assumed they're sandboxed like Claude's Bash commands. Right?**

That assumption is wrong for Claude Code. Command hooks run outside your Bash sandboxing policy, meaning the limits your organization sets on the files, hosts, and credentials available to Claude's shell commands. A managed policy that requires sandboxing therefore doesn't confine what a command hook can touch. Hooks have their own control, the `allowManagedHooksOnly` key, and that's the setting to look at when you plan how command hooks are handled across your organization's computers. Treat it as a separate item from the `sandbox` keys in your managed settings, since tightening the sandbox's file or host rules won't reach command hooks.